**Could someone show a PHP example of uploading a file to Claude that lasts 24 hours, and printing when it runs out?**

With the Anthropic PHP SDK 0.43.0 or later, the Claude Files API (out of beta, no beta header) handles this in one upload call:

```php
use Anthropic\Core\FileParam;

$temporary = $client->files->upload(
    file: FileParam::fromString($content, 'report.txt', contentType: 'text/plain'),
    expiresInSeconds: 86400,
);
echo $temporary->expiresAt?->format(DATE_ATOM), "\n";
```

`FileParam::fromString()` wraps the in-memory `$content` with a filename and content type. The value 86400 is one day in seconds, counted from the upload. The returned object's `expiresAt` property holds the expiry time, and `format(DATE_ATOM)` turns it into a printable timestamp. The nullsafe operator `?->` covers files with no expiry, whose `expiresAt` is `null`.